**I've been assuming our Claude Cowork rollout only counts as a success once everybody is on the same set of plugins. Is that the right bar?**

No, at least not by the standard in Anthropic's guide "Deploying Claude across your organization". Plugins are a way to customize Claude Cowork, and the guide states, "You don't need every employee using the same plugins to call a deployment successful." It sets two other conditions instead. Every employee should be more productive than they are today, and there should be a clear path to the next rung of the adoption ladder, the guide's image for successive levels of use. By that measure, two colleagues could work with different plugins and the deployment could still succeed, provided both have become more productive and have a next step ahead of them.